A treasury analyst sees an error in one session and wrong numbers returned by a data lookup in another. He wants to know what details to have ready before reporting them.

The TRES Finance plugin for Claude Code collects such reports through its `tres-request-skill-update` skill, which gives Claude a question list per category. For a bug report, Claude asks what exactly happened, what he expected instead, what he was doing at the time (steps to reproduce), what any error message said, and for a specific example such as a tx hash, wallet address or the input he used.

For an MCP / data issue, meaning the TRES MCP returned wrong data, missed fields or behaved unexpectedly, Claude asks which MCP tool or query was involved, what data came back and what was wrong with it, what he expected, and which query or identifiers he used.